If every value Claude returns is something the application looks up, such as a product ID, then what reaches end customers is the builder's own data. A field that accepts open text breaks this arrangement and isn't a limit, even though it sits in a schema. Builders of non-promptable offerings, which need limits enforced by the product, get these lookup values from Claude through the Claude API feature called structured outputs.